**Telling whether the console has stored server-side checks as off**

A switch in the off position doesn't prove that the Enterprise Admin Console has stored Claude Desktop's server-side Auto mode checks, the review by the provider behind an LLM gateway, as off. The sign of a stored value is a **Reset to default** label in the switch's row. When the label is missing, flip the switch on, flip it off again, and finish with **Save changes**. All of this happens in **Organization settings**, under **Desktop 3P**, on the **Connection** page, at the switch named **Server-side Auto mode checks**.